# Code review: a Windows `.reg` file for Claude Desktop on Claude for Government

An administrator submitted this draft, adapted from the **Export** menu in Claude Desktop's configuration window:

```text
Windows Registry Editor Version 5.00

[HKEY_CURRENT_USER\SOFTWARE\Policies\Claude]
"bootstrapUrl"="https://<claude-for-government-host>/gateway-api/user/bootstrap"
"disableDeploymentModeChooser"="true"
"deploymentMode"="3p"
"bootstrapOidc"="<identity-provider-settings>"
"coworkTabEnabled"="true"
```

**The bracketed line names the wrong hive.** It should say `HKEY_LOCAL_MACHINE`, and any exported `.reg` file deserves this check before deployment. With the values under `HKEY_CURRENT_USER`, every user is prompted after sign-in to allow the gateway address that Claude for Government sends for model inference. Move all the values, not just some: as soon as `HKLM\SOFTWARE\Policies\Claude` holds any value, Claude Desktop stops reading `HKEY_CURRENT_USER` altogether, so everything must share a hive with `bootstrapUrl`.

**Remove `bootstrapOidc`.** Keys that configure a separate sign-in provider, including `bootstrapOidc` and `inferenceGatewayOidc`, do not work with Claude for Government. The app cannot be wired directly to the agency's identity provider.

**Remove `coworkTabEnabled`.** Claude Desktop follows Product availability on the portal's Config page to decide whether Chat, Cowork, Code, and Advanced file analysis are on. The same applies to `desktopHome` and `chatAdvancedFileAnalysisEnabled`.

The approved version:

```text
Windows Registry Editor Version 5.00

[HKEY_LOCAL_MACHINE\SOFTWARE\Policies\Claude]
; substitute the Claude for Government host
"bootstrapUrl"="https://<claude-for-government-host>/gateway-api/user/bootstrap"
"disableDeploymentModeChooser"="true"
"deploymentMode"="3p"
```

Claude Desktop reads these as string (`REG_SZ`) values by name. Intune, Group Policy, or another tool that writes machine policy can deliver them.